**Q: I help run our company's Claude Enterprise setup, and a coworker told me that once skill and plugin scanning is on, we can stop worrying about where a plugin came from. Is that right? And when does the check actually happen?**

Your coworker is mistaken. Anthropic calls Claude's skill and plugin security scanning "one layer of protection" and advises that you still install only from sources you trust. As for timing, the scan runs automatically at two moments: when someone uploads a third-party skill or plugin, and when someone edits one. It looks for malicious content before the skill or plugin can run in your organization. The feature is for Enterprise plans and was announced as a beta on August 6, 2026.